Planning a two-arm trial of a wound dressing, a nurse scientist must decide how often healing will happen in each group before he can work out how many people he needs. He is tempted to pick round numbers. Section 9.2 (Sample Size Determination) of the clinical trial protocol template in Anthropic's clinical-trial-protocol skill, in the anthropics/healthcare repository, asks for more support than that.

For each study arm, the template requires the assumed event rate when the outcome is dichotomous (yes or no, such as healed or not), or the mean and variance when the outcome is continuous. Those assumptions should be justified and referenced by historical data as much as possible. It further requires the statistical method used to calculate the sample size, with a reference for that method and for any software used. He gathers earlier healing data and cites both his method and his program.